Looking for a starting point for your first custom artifact in Claude? Browsing what coworkers have shared can suggest one, and when something fits, you can create a version of your own. The place to do this is Explore, which is in beta and depends on being available in both your region and your organization.